**`withOptions()` returns a client with new settings and the same pools**

`withOptions()` is an Anthropic Java SDK method found on every client and service. It produces an object with temporarily modified configuration, such as another base URL or retry count. The returned object runs on the connection pool and thread pools that already exist, and the client or service you called it on keeps its settings. That makes it the right choice over constructing a second client.

```java
AnthropicClient client = AnthropicOkHttpClient.fromEnv();

AnthropicClient clientWithOptions = client.withOptions(optionsBuilder -> {
    optionsBuilder.baseUrl("https://example.com");
    optionsBuilder.maxRetries(42);
});
```